**What happens once I confirm my TRES plugin feedback, and what if the submission errors out?**

On success, the `tres-request-skill-update` skill of the TRES Finance plugin for Claude Code has Claude say: "Your feedback has been submitted — thank you! The team will review it." When the feedback was a bug or blocker, Claude adds: "If this is urgent, reach out to the team directly as well."

If the call to the TRES MCP tool `save_ai_conversation_feedback` fails, Claude is told to surface the error that the tool returned and make two suggestions. One is to check that your TRES API token is valid, and the other is to try again, because the problem may be transient.